Web queries can fill gaps in a list of a drug's competitors: "[indication] discontinued program" and "[target] trial terminated" find withdrawn and failed programs, "[indication] treatment guidelines" identifies standard of care, "[target] inhibitor pipeline" finds same-target programs, and "[indication] phase 3 pipeline [current year]" catches recent entrants. Such queries supplement the trial registry, which is primary, and ChEMBL, which enumerates targets and mechanisms. If the user has licensed data, pipeline and competitor work preferably starts there. This tool guidance comes from the enumeration phase of Anthropic's asset-comps skill in anthropics/life-sciences.